**Our help widget shows replies in a small panel, and Claude Opus 4.8 sometimes writes more than fits. What should I put in the prompt?**

State plainly that you want less. Claude Opus 4.8 sets its response length by how complex it judges the task to be, so a product that depends on a certain style or verbosity might need prompt tuning. An instruction like this one reduces verbosity:

```text
Provide concise, focused responses. Skip non-essential context, and keep examples minimal.
```

The line asks for three things: focused answers, no non-essential background and few examples. Add it to the prompt that drives your widget, then check whether the replies suit the panel.